A project manager at a bike-repair booking service has one vague ticket on the board: "let customers log in with Claude." Nobody knows what order the work goes in. The feature is signing in with Claude, currently in beta, and the ticket splits into six steps:

1. Choose a client type.
2. Create the OAuth app in the Claude Console.
3. Set up client authentication. A public client, which sends no credential, skips this step.
4. Write the sign-in code that uses the app.
5. Test it.
6. Publish it.

The first three steps together produce the OAuth app in the Claude Console. Coding comes fourth because the code uses that app. Endpoints, parameters, and behavior can change during the beta, and the feature might not be suitable for production use.